In Anthropic PHP SDK middleware, `$next` runs the remaining chain and sends the request, and the number of calls to it sets the outcome:

- With no call, the middleware returns its own response, such as a cached one.
- With one call, the request is forwarded.
- With several calls, follow-up requests go out, such as a custom retry.

The innermost `$next` is also where the SDK refreshes access tokens and signs or authorizes requests to cloud platforms. Each call is therefore signed again, after whatever change the middleware made.

```php
return $next($request->withHeader('my-header', 'value')); // one call: forwards, signed after the edit
```